**Q: Minimum version for the session functions in the Python Agent SDK? My environment was set up a while ago.**

You need v0.1.51 or newer. That is the release of the Python package `claude-agent-sdk` in which the Claude Agent SDK's session management functions landed, the ones such as `list_sessions()` that read stored conversation transcripts back from disk. An environment pinned to anything older has to be upgraded before you can use them:

```bash
pip install -U "claude-agent-sdk>=0.1.51"
```

In a notebook, the equivalent is `%pip install -U "claude-agent-sdk>=0.1.51"`.